A code reviewer at a logistics company notices that three services write the same setting differently. One leaves the overrides out, one sends null, and one sends an empty object. He wonders whether Claude is being offered different tools in each case.

It is not. In the Claude Messages API, the browser toolset (`browser_toolset_20260801`) and the computer toolset (`computer_toolset_20260801`) each take an optional `configs` field, and absent, null and `{}` are equivalent. These three `tools` entries mean the same thing:

```json
{"type": "computer_toolset_20260801"}
```
```json
{"type": "computer_toolset_20260801", "configs": null}
```
```json
{"type": "computer_toolset_20260801", "configs": {}}
```

The overrides are sparse and keyed by member name, a member being one part of the tool family, such as `zoom`. Only members that need a change get a key, and every member whose key is missing keeps its defaults.